**A flaky assertion in the test suite**

An end-to-end test at a parking-app company logs a test account out of Claude, then asserts one second later that a connected third-party tool has lost access. The test passes for weeks and fails once.

It exercises the Admin API member sign-out for Claude Enterprise, `POST /v1/organizations/users/{user_id}/sign_out`, which is in beta. The request ends the OAuth tokens issued for the calling organization, whichever app holds them. Claude Code, third-party apps, and any other holder must sign in again.

Timing explains the failure. A token almost always stops working at once, but the upper bound is an hour. The test should poll the tool and report a failure only if access lasts longer than that. It should also use a token issued for the organization whose key makes the call, because tokens for other organizations or for the person's account keep working.